An operations chatbot is migrating a database when the engineer types "abort." The developer needs to tell Claude that the migration is over without claiming that it succeeded or that a specific error occurred.

On the Claude API, an async tool call is ended early with a `failed` result. Its `content` has three parts in order: what identifies the work, any output not yet sent, and a fixed closing text.

```json
{
  "type": "tool_result",
  "tool_use_id": "toolu_01",
  "content": "Job 12: 14 of 40 tables copied. This tool call was stopped before it finished. Its outcome is unknown.",
  "status": "failed"
}
```

This block is purely information for Claude: it says that the call has ended. The migration process itself is untouched by it and would go on copying tables. The developer's own code must stop that work separately.